Moving an array from managed code to native code calls for `pin_ptr`, and the reverse direction calls for `Marshal::Copy`, according to the Zoom plugin's Video SDK Windows guide. Strings cross with `marshal_as<std::wstring>` or `gcnew String()`. Native handler classes hold a `gcroot<T^>` reference for callbacks, and those callbacks are exposed as C# events. The wrapper's author should also document which thread callbacks fire on and what threading the events require. All of this comes from the guide's Complete Wrapper Checklist for C++/CLI wrappers around native C++ libraries.